**Q: I installed the offline Claude Desktop package over the standard one on Ubuntu, yet our firewall still logs `apt` reaching for `downloads.claude.ai`. What did I skip?**

Anthropic's apt repository is probably still configured. As long as it stays, `apt` keeps contacting `downloads.claude.ai`. The full switch from the standard package to the offline package on Linux has three parts: choose an offline version that is the same as the installed version or newer, install it with the usual offline install steps, and then remove Anthropic's repository:

```bash
sudo rm -f /etc/apt/sources.list.d/claude-desktop.list /etc/apt/sources.list.d/claude-desktop.sources /etc/apt/sources.list.d/claude-desktop-updates.sources
```

That last command is the step you're missing.